**Lab exercise: a capital-city script with the Anthropic Ruby SDK**

In this exercise you send one question to Claude Opus 5.6 through the Claude API and print the answer from Ruby.

**Step 1.** Add the library with `gem install anthropic`.

**Step 2.** Make a credential available to the process. A client built with no arguments looks in the environment for `ANTHROPIC_API_KEY`, `ANTHROPIC_AUTH_TOKEN`, or a profile created by `ant auth login`. That form is the preferred one for local development, and it keeps the key out of your file.

**Step 3.** Save and run this script:

```ruby
require "anthropic"

client = Anthropic::Client.new

message = client.messages.create(
  model: :"claude-opus-5-6",
  max_tokens: 16000,
  messages: [
    { role: "user", content: "What is the capital of France?" }
  ]
)

message.content.each do |block|
  puts block.text if block.type == :text
end
```

**Things to notice.** The model name is written as a Ruby Symbol, `:"claude-opus-5-6"`. The reply is not a single string: `message.content` holds an array of block objects of different classes, among them TextBlock, ThinkingBlock and ToolUseBlock.

**Experiments.**

1. Change the condition to `block.type == "text"`. Nothing prints, because `.type` returns a Symbol and the String never equals it.
2. Delete the condition entirely. Any entry that is not a TextBlock now raises NoMethodError when `.text` is called on it.
3. Read, but do not commit, the alternative constructor `Anthropic::Client.new(api_key: "your-api-key")`. Reserve it for cases in which your program must inject one specific key.